DeepIP, the AI patent intelligence platform with a connector for Claude, has two reference links in its Claude marketplace listing. According to that listing, the product documentation is at https://docs.deepip.ai/ and the privacy policy is at https://www.deepip.ai/privacy-policy. Both links appear with the instructions for setting up the connector.